**Polling every minute inside an open Claude Code session**

For repeated checks as frequent as once a minute, with access to local files and the same MCP servers and permission prompts the current session already has, Claude Code provides `/loop`. It depends on that session: closing the session or turning off the machine stops it from running. Unlike cloud and Desktop scheduled tasks, which persist across restarts, it comes back when the session is resumed with `--resume`, and that restoration has exceptions.